Breaking out on every idle event is a mistake in a Java client for Claude Managed Agents, since an idle session may be waiting for the client to act. The exit has to be conditional: stay on the stream while action is required, and leave for any other stop reason. The beta API in the Anthropic Java SDK expresses the test through `stopReason().isRequiresAction()` on the typed idle event.

```java
try (var stream = client.beta().sessions().events().streamStreaming(session.id())) {
    for (var event : stream) { // Java SDK 3.3.0+
        if (event.isSessionStatusIdle()) {
            // requires_action: keep streaming
            if (!event.asSessionStatusIdle().stopReason().isRequiresAction()) break;
        }
    }
}
```